**Q: We want to ship Linked billing to paying customers next quarter. Is Claude Platform OAuth a finished, stable API that we can treat as fixed?**

No. Claude Platform OAuth, which includes Linked billing (the feature that lets a customer's Claude organization pay for your app's usage), is a Beta Service. That means prerelease software, provided under your agreement with Anthropic, such as the Commercial Terms of Service, together with the Service Specific Terms.

Two consequences matter for your schedule. First, endpoints, parameters and behavior can all change while the beta runs, so an integration written today may need updates. Second, Anthropic warns that the service might not be suitable for production use. Weigh that warning before committing to a launch date, and leave engineering time for adjusting to changes.